**Meeting minutes: cost planning for a Claude tagging service on Microsoft Foundry**

*Present:* Priya (platform), Tomas (catalog), Wen (finance).

**1. Nightly tagging job.** Tomas confirmed that the job labels product listings overnight and that no user waits on its responses. The interactive editor does have someone waiting on each reply. The group recorded the nightly job as a candidate for batch processing and left the editor out.

**2. Platform support.** Wen asked whether batch processing can be counted on for Foundry traffic. Priya declined to answer from memory. Feature availability on Microsoft Foundry, Amazon Bedrock and Vertex AI changes across releases, so it has to be looked up in current documentation. No saving enters the plan until that lookup is done.

**3. Model age.** Priya suspects the configured Claude model sits a generation or two behind the current one in its tier. Moving up to the current model is a cost lever, so the profile will flag the gap if she confirms it.

**4. `effort` handling.** Tomas proposed copying an `effort` value from an old design document into the upgrade plan. The group rejected this. Whether a model accepts `effort`, which levels it supports, and what it does by default for `thinking` and `effort` are per-model details that shift between releases. The live Models API or current documentation settles them.

**Actions**
- Priya: check Foundry availability for each feature in the plan.
- Priya: look up `effort` support, levels and defaults for both the configured model and the current one.
- Tomas: list any other jobs with no waiting user.